**Q: I want separate error messages for "typo in the ID" and "belongs to another company". Shouldn't the Claude Tag API send a 403 for the second?**

It sends `404` for both. In the Claude Tag API (beta, Claude Enterprise organizations only), a Slack channel or workspace that your organization doesn't own gets the same `404` as one that doesn't exist, so the response gives you nothing to branch on. Write one message that covers both possibilities.

To investigate, check the ID and then check ownership. Your organization owns a workspace and its channels while the connection that an organization owner made in claude.ai is active. In a lookup by Slack ID, a `404` can also point to an Enterprise Grid workspace that isn't set up.